PHP code written for Claude Opus 4.7 or 4.8 that never mentions thinking gets none from those models. Point the same Anthropic PHP SDK call at Claude Opus 5 and the model thinks, because thinking is its default. The mode that runs is adaptive thinking, where Claude chooses dynamically when and how much to reason, exactly as if the call had included this argument:

```php
thinking: ['type' => 'adaptive'],
```